An agent built on the Claude API rarely needs the same amount of reasoning at every step, and a product's incoming requests are often a blend of easy and demanding ones. Both situations call for reasoning depth that changes from one request to the next. Adaptive thinking suits them, since it leaves the choice of whether and how long to think to Claude on each request.